An engineer with the organization developer role is automating invoice classification for an accounting product on Claude Platform. He needs two credentials: one of his own that spans several workspaces for testing, and one for the production job that belongs to no particular colleague.

He can create the first himself. Organization developers and organization admins can create personal API keys scoped to the organization, which act as their owner and work in several workspaces. The second is a service account key, which acts as a service account, and only organization admins can create those. He has to ask an admin for it.

If he just wants to experiment, the default workspace is open to him. It has no member list, so organization developers and admins can create personal keys and legacy workspace keys there from the API keys page of the Claude Console.